A finance team whose HR roster, headcount budget, and general ledger (GL) disagree about which people are on the books can follow a short workflow to line them up. The workflow runs in Claude Cowork, is estimated at 10 minutes, and compares the HRIS (HR system of record) with the budget and the GL. Claude Academy publishes it as the Finance use case called "Reconcile headcount."